A platform engineer at a medical billing firm has a list of jobs that go beyond sending prompts. She wants to measure prompt length beforehand, look up available models, administer the organization, support compliance review, and have Claude operate a computer. Her firm accepted Anthropic's Business Associate Agreement (BAA), and she needs to know which of these jobs it reaches.

On the Claude Platform first-party API, in a HIPAA-ready organization, the Token Counting API, Models API, Org Management API, Compliance API and Computer Use are all eligible. They are covered under versions of the BAA accepted after 4/1/26, so she should check the acceptance date. To use the first-party API with protected health information, the Primary Owner must sign the BAA and then contact Anthropic or its Sales team to get it turned on. Claude Code Computer Use (beta) has a different status: it is not covered.